**Q: Once the customer-escalation skill in Anthropic's customer-support plugin has written the brief, it posts it to the team channel automatically, right?**

No, the skill frames posting as an offer. After the escalation brief (the structured write-up for the target team) is generated, the customer-escalation skill's seventh and last step tells Claude to offer next steps as questions. There are four:

- Posting the brief in a chat channel for the target team.
- Updating the customer with an interim response.
- Setting a follow-up reminder to check on the issue.
- Drafting a customer-facing update with the current status.

The skill's suggested wording includes "Should I update the customer with an interim response?" and "Want me to set a follow-up reminder to check on this?"